Part of what each claude.ai Research run costs is reported without a tag value, whether or not the chat is tagged. The Usage and Cost Analytics API on Claude Platform (beta header `analytics-usage-cost-2026-08-24`) treats other usage the same way. An app may give members no means to set tags, or may not send the tag along with some usage from a tagged chat or session. Usage can also happen in a project without the project being recorded. All of this lands in the expected rows where `tags.claude_apps` is `null`.